The `audit-support` skill in Anthropic's finance plugin states that ineffective entity-level controls are strong indicators of a material weakness, and it singles out audit committee oversight and tone at the top. Entity-level controls are broad controls that operate at the organizational level and affect multiple processes. The skill defines a material weakness as a deficiency, or combination of deficiencies, such that there is a reasonable possibility that a material misstatement of the financial statements will not be prevented or detected on a timely basis.